**Q: What happens if I switch someone to a custom role in Claude Enterprise but forget to put them in a group?**

They lose access to all governed features, meaning the features your custom roles control. In Claude Enterprise, custom roles are assigned to groups, and a member whose role is "Custom" gets capabilities through the groups they belong to. A member migrated without group or role coverage has nothing granting those capabilities.

Check before you migrate: every member you plan to move should be in at least one group, and that group must be assigned to a custom role. Being in a group that has no custom role attached isn't enough. Add anyone who is uncovered to the appropriate group first, then change their role.